Per-user overrides win over every inherited level in the Claude Enterprise spend limit hierarchy. An admin creates one with `POST /v1/organizations/spend_limits` in the Spend Limits API, and from then on the member's group limit, seat tier limit and organization-wide default no longer determine that person's cap. The member's row from `GET /v1/organizations/spend_limits/effective` reflects the change by reporting `source` as `user`.